**Advice column: "We use Claude on more than one platform and want a monthly cap everywhere"**

*A reader writes:* We have workspaces on the Claude API and also use Claude Platform on AWS. I want every workspace capped monthly, with a warning email first. What will get in my way?

*Reply:* A workspace, the unit that separates a team's or project's usage inside your organization, accepts a monthly spend limit and rate limits. Both exist to curb overuse and keep sharing fair. They can keep a workspace below the organization's limits and can never raise those limits.

To set the monthly cap, open `platform.claude.com/spending/spend-limits` in the Claude Console. Under **Workspace limits**, pick the workspace from the dropdown, then use **Set limit** or **Adjust limit** beside **Monthly spend limit**.

Three things can get in your way.

1. **The platform.** On Claude Platform on AWS, and on Claude Models on Google Cloud (Anthropic managed), spend limits are not available for the default workspace.
2. **The billing arrangement.** Email alerts, which go out when spending reaches an amount you choose, are offered if Anthropic bills your organization directly. Where that holds, click **Add notification** or **Edit** next to **Email notifications** on the same page.
3. **The reach of a default-workspace cap.** Where you can set one, it might not count or stop usage from the Claude Console (playground, for example) or from Claude Managed Agents sessions. The same gap covers Claude Code and Claude Desktop when a member signs in with a Claude Console account and uses the default workspace. Your organization's spend limit does apply to all of that usage, so review that number as well.